**Blocklist or allowlist for the sites Claude opens**

Admins of Claude Desktop on third-party (3P) can let Claude open everything but a few sites in the built-in browser, or nothing but a few. The first approach is the default and lists exclusions in `builtinBrowserBlockedDomains`, for example:

```json
["example.com", "*.example.org"]
```

The second names permitted sites in `builtinBrowserAllowedDomains`, and from version 19.9903.0 the blocked list wins for a site on both. Neither approach opens a site that Anthropic's site safety check blocks, and neither governs loopback addresses such as `localhost`. The choice is made with `builtinBrowserDefaultDomainPolicy`: `allow` or unset for the first, `block` for the second.